**Q: The Video Game Studio plugin only builds new 2D games from scratch, right?**

No, it is broader on both counts. The Video Game Studio plugin in the Claude marketplace includes a skill named `video-game-studio`, and that skill's description says to use it "when someone wants a game made or improved, 2D or 3D." Improving a game is therefore in scope alongside making one, and three-dimensional games are covered as well as two-dimensional ones. The description closes with a claim about polish: "Makes it look finished." On the plugin's page, `video-game-studio` appears under the heading "What's included" and is labeled as a Skill.